An invoice-extraction service built on Claude relies on a long system prompt, several tools, a connected MCP server and a schema for its output. A manufacturing client will hold its own bucket, and the service's developer is listing which parts of this configuration appear in the readable copies that the client's team can open.

Those readable copies of prompts and responses are called Transcripts in Enterprise Frontier Safeguards (EFS). On Claude Platform, Transcripts leave out four things: the platform's system prompt, tool definitions, MCP server definitions and output schemas. They still show user messages, Claude's responses, and tool calls with their results. Omission from Transcripts is no guarantee of secrecy, because a customer who holds the bucket and sends requests might infer added text such as the system prompt and tool definitions. The developer should keep secrets out of that text.